SDK-rendered custom UI in the Zoom Meeting SDK for Windows, built on `ICustomizedVideoContainer`, divides responsibility between developer and SDK. The developer handles window creation, sizing and positioning; chooses which participants are visible and where with `SetPos`; picks active speaker or gallery layout; adds their own buttons and toolbar; and sets the background color with `SetBkColor`. The SDK keeps the actual video decoding and rendering, the D3D pipeline, frame timing, and video quality and resolution scaling. This split appears in the Zoom plugin's Meeting SDK (Windows) skill.